A mounted GitHub repository is the second source of skills for an agent in Claude Managed Agents (beta), alongside the agent's `skills` array. Skills are reusable, filesystem-based resources of domain expertise, and the agent can load them from a repository mounted on the session. That repository becomes part of the agent's trust boundary, so mount only repositories you trust. Amazon Bedrock is the exception: agents there take skills from folders, and neither a GitHub repository nor the Skills API is involved.